**No text or heavy token use on Claude Sonnet 5.6**

A Claude Sonnet 5.6 response that hits the `max_tokens` output limit with no text in it, or one that consumes far more tokens for an answer of no better quality, can result from one particular effort setting. The model offers five effort levels through the Messages API parameter `output_config.effort`. A developer testing them for quality and cost should work through the other four first. The level that carries these risks, and that belongs at the end of the test order, is `max`.